The Models API gives programmatic access to the limits and capabilities of Claude Opus 5.5, the legacy Opus model whose ID on the Claude API is `claude-opus-5-5`. A developer on Claude Platform can therefore have software query this information directly. It serves as an alternative to reading a specification table and copying the model's limits into an application by hand.